An operations manager has inherited a pile of blockchain reports from a colleague who changed teams. Some are out of date, and some still update on a timer. She wants to find them, look at them and clear out what nobody uses.

The Allium connector for Claude, whose marketplace listing says users can build dashboards and schedule refreshes of blockchain data, has tools named for this upkeep. The dashboard tools are:

```
read_dashboard
search_dashboards
delete_dashboard
```

The schedule tools are:

```
list_query_schedules
delete_query_schedules
```

Her task follows the names in order. `search_dashboards` corresponds to finding the dashboards, `read_dashboard` to looking at one, and `delete_dashboard` to removing it. For the timed updates, `list_query_schedules` corresponds to seeing the schedules and `delete_query_schedules` to removing them.